# Decision guide: which credential adds or lists federation rule workspaces in the Claude API?

Two Claude API endpoints share the path `/v1/organizations/federation_rules/{federation_rule_id}/workspaces`. Choosing the method and choosing the credential are separate decisions, and this guide takes them in order.

**First, pick the operation.** To add a workspace to a federation rule, call Add Federation Rule Workspace:

```
POST /v1/organizations/federation_rules/{federation_rule_id}/workspaces
```

To see the workspaces of a rule, call List Federation Rule Workspaces:

```
GET /v1/organizations/federation_rules/{federation_rule_id}/workspaces
```

**Next, check the credential you hold.** Each of these endpoints requires an OAuth access token with the `org:admin` scope.

- If all you have is an Admin API key, you need a different credential. Neither the `POST` nor the `GET` endpoint accepts Admin API keys.
- If your OAuth access token lacks the `org:admin` scope, it does not meet the requirement.
- If your OAuth access token carries `org:admin`, it is the credential that both endpoints call for.

**Finally, get a token if you lack one.** There are two ways to obtain it. One is to run this login command with the scope flag:

```
ant auth login --scope org:admin
```

The other is to obtain the token from a workload identity federation (WIF) rule. The same two routes supply the token for the endpoint that removes a workspace from a federation rule, which also does not accept Admin API keys. Anthropic's documentation points to the guide "Manage WIF with the Admin API" for these endpoints.